The "noindex" instruction is the standard way to tell Google and other search engines not to show a page in search results. Every shared Claude chat page carries it, including chats shared by public link on Free, Pro, Max, and Ultra plans. Major search engines honor the instruction. Anthropic can't guarantee that every crawler on the internet does the same.